**Setting a liveness probe for on-demand runners**

Two minutes is the least time to allow a liveness probe that watches an on-demand self-hosted runner for Claude Code. The figure came with version 2.1.345 on December 10, 2026, when these runners were changed to keep retrying their registration. During those attempts the probe gets no reply from the runner's health page, `/healthz`.